By default, the report builder for a `/claude-api build-eval` eval of a Claude-powered app can summarize a variant from the first line of its change notes, `change.md`. Structured details can be supplied too: a `description`, a `label`, a `suspicious` field, and a `target` set to `"system_prompt"`, `"skill"`, `"tools"` or `"code"`. These four fields go in `summary.json` inside the variant directory, a file that may be left out.